# Porting on-demand compaction from Python to other SDK languages

Teams that prototype in Python and ship in Go, C#, Java, PHP or Ruby meet the same fields under different spellings. On-demand compaction is a Claude API beta, enabled by the `compact-2026-09-04` header, in which a request carrying `"compaction": {"type": "summarize"}` returns a summary of the conversation in place of a reply.

| API / Python name | Java, PHP | C#, Go | On a compaction request |
|---|---|---|---|
| `max_tokens` | `maxTokens` | `MaxTokens` | Set it high enough for the summary |
| `context_management` | `contextManagement` | `ContextManagement` | Omit |
| `stop_sequences` | `stopSequences` | `StopSequences` | Omit |
| `output_config.format` | `outputConfig.format` | `OutputConfig.Format` | Omit |
| `tool_choice` | `toolChoice` | `ToolChoice` | Omit when its type is `any` or `tool` |

Ruby spells the format field `output_config.format_`, with a trailing underscore.

The omissions have two different reasons. Context management and on-demand compaction cannot share a single request. The three output controls would have no effect on a summarization call, and the API rejects a request that includes them.

The token limit deserves a second look during a port, because a value copied from a chat request may be too small. It bounds the entire call, thinking that precedes the summary included, and a call that runs into it produces no summary. Claude Opus 5.6 writes long summaries, so give that model 16,000 tokens or more. When it runs at the `xhigh` or `max` effort level, raise the value to 64,000 or more and stream the response.

One more name changes outside the request itself. To learn whether a model supports on-demand compaction, call the Models API with the same beta header and read `capabilities.compaction` on the model. C# and Go expose that field as `Capabilities.Compaction`.